A newly promoted support manager wants Claude Cowork to help with her team's daily work, and she assumes she must write every instruction from a blank page.

She can begin with something ready-made. Anthropic publishes Cowork plugins, which are packaged sets of skills built around a job, for common knowledge-work roles: finance, legal, sales, marketing, customer support, product management and more. Each one is built and maintained as a starting point.

That leaves her three routes. She can install the customer support plugin off the shelf and use it as it is. She can install it and then customize it so it matches her team. Or she can build her own plugin instead. The published plugins are in Cowork under Customize → Plugins.